Type of Change is the section of the anthropics/claude-cookbooks pull request template in which a contributor classifies a pull request. It lists six checkboxes:

```markdown
- [ ] New cookbook
- [ ] Bug fix (fixes an issue in existing cookbook)
- [ ] Documentation update
- [ ] Code quality improvement (refactoring, optimization)
- [ ] Dependency update
- [ ] Other (please describe):
```

The instruction is to check all that apply, so more than one box can be marked. A box is checked by replacing `[ ]` with `[x]`, and choosing Other calls for a description.